**Last step of rotation: retiring last year's environment key on self-hosted Claude Managed Agents. `revoke-key` wants an `etok_` value. Where does it come from?**

That value is the key's ID. Find it by running `cma-server-admin list-keys` with the `-base-url`, `-env` and `-key-file` flags that you used when minting the replacement. Then pass it as `-key-id`, with the server API key in `ANTHROPIC_API_KEY`:

```bash
echo "$ANTHROPIC_API_KEY" | ./cma-server-admin revoke-key \
  -base-url http://127.0.0.1:8400 -env env_01595EKxaaTTGwwY3kyXdtbs \
  -key-id etok_01AbCdEfGhIjKlMnOpQrStUv -key-file -
```

Substitute your own environment ID and key ID, and keep the port-forward running if you use the `127.0.0.1` address. Revoke only when no worker uses the old key anymore, because a worker still on a revoked key gets a `401` error and gives up its session.